An engineer at an HR software company has written an internal runbook for keeping customers' safety data in the company's own bucket, based on Claude Platform. The product also runs on Amazon Bedrock (bedrock-runtime) and Claude Models on Google Cloud (Google managed), and he plans to repeat the runbook there.

It does not carry over. The main setup steps for Enterprise Frontier Safeguards (EFS) for customer traffic are for Claude Platform, and these two platforms each have their own. On Amazon Bedrock, he follows "Offer Enterprise Frontier Safeguards on Amazon Bedrock" to apply and set up EFS. On the Google managed platform, he follows the Google Cloud setup steps for platforms in place of the other setup steps.

On both, EFS is in beta on the Messages API and lists Claude Fable 5.2, Claude Fable 5.1 and Claude Fable 5.